`user.define_outcome` opens a Claude Managed Agents (beta) scheduled run by default whenever the run exists to produce one deliverable. A weekly report, a scan's findings file, a dataset and a PR all qualify. The event goes in the deployment's `initial_events` along with a drafted starter rubric, which is the same default that applies to sessions. Delivery steps don't change the choice: a run that produces a report, a dataset or a PR keeps its outcome even when it then emails or posts the result.